**Reducing or removing the "How is Claude doing?" surveys**

The "How is Claude doing?" question in Claude Code is a session quality survey, and there are two ways to adjust it. A sample rate is configured through the `feedbackSurveyRate` setting. Turning the surveys off entirely is the job of an environment variable, `CLAUDE_CODE_DISABLE_FEEDBACK_SURVEY`, which takes effect with the value `1`.

```json
{
  "env": {
    "CLAUDE_CODE_DISABLE_FEEDBACK_SURVEY": "1"
  }
}
```